**An empty EFS value after listing user profiles**

A platform that lists its customers' user profiles on Claude Platform finds no Enterprise Frontier Safeguards (EFS) status in the results. Java code sees `Optional.empty()`, Ruby sees `nil`, Python and Rust see `None`, and the underlying value is `null`. The empty value is how listing behaves, so it doesn't reveal whether a customer is approved. Checking several customers takes one `GET /v1/user_profiles/{id}` request per profile, because retrieval is what returns the status in `programs.efs`.